# Decision Guide: Where Does a Change to the Anthropic SDK for Go Belong?

The CONTRIBUTING.md file of the anthropics/anthropic-sdk-go repository describes different routes for different kinds of change to the Anthropic SDK for Go. Find the case that matches yours.

**You want the documentation changed.** Open an issue to suggest the change. The documentation for the SDK lives at platform.claude.com/docs/en/api/sdks/go.

**Your change touches generated code.** This covers most of the SDK, which is produced by a code generator. Your edit will persist from one generation to the next, but be prepared for possible merge conflicts between your manual patch and the changes that come from the generator.

**Your change is in `lib/` or `examples/`.** The generator never modifies what these two directories contain. Files in `examples/` can be freely edited, and new ones can be freely added.

**You want another project to use your local copy of the SDK.** Edit that project's `go.mod` file and give it a replace directive, which points the module path at a directory on your machine. The Go command line can make the edit for you:

```sh
$ go mod edit -replace github.com/anthropics/anthropic-sdk-go/v2=/path/to/anthropic-sdk-go
```

The left side of the equals sign is the module path, which ends in `/v2`. The right side is a placeholder for the location of your local source copy.